A ceramicist with twenty years at the wheel wonders whether AI has any place in his studio. He has never put his process into words, so he finds it hard to decide what he would even ask it to do.

Claude Academy's AI Fluency for Creative Work course fits his situation because of how it uses the Two Nested Loops of the 4D Framework. In that framework, Description and Discernment form an inner loop, and Delegation and Diligence form an outer loop. The course applies them differently: the inner loop serves to articulate your own creative practice, and the outer loop serves to make decisions about AI's role in it. He would use the inner loop to state how he works, and the outer loop to decide where AI belongs.